Transcripts that remain until someone deletes them, and no eligibility for zero data retention (ZDR) apart from one exception: these two properties are listed side by side for the same beta product. The exception covers self-hosted deployments under Legacy ZDR. The transcripts remain because the resource that produces them, the session in which an agent runs, is stateful. Both properties describe Claude Managed Agents and its sessions.